# Support thread: "Can I declare two screens?"

**Developer:** Our agent on the Claude API works in a desktop accounting app and also fills in web forms. I planned to give it two screen tools: the `computer_toolset_20260801` entry for the desktop, and a `computer_20251124` entry pointed at a browser window. Will that work?

**Support:** It won't. A request that declares the computer use toolset cannot also declare `computer_20251124`. The same ban covers any other tool whose name is `computer`, so check your custom tools too.

**Developer:** Could I rename the toolset and give it a display number?

**Support:** The entry has no place for either. Member names, meaning the names of actions like `left_click` and `key`, are fixed by the toolset version, so `name` isn't accepted. Display size and display number aren't accepted because coordinates always refer to pixels in the screenshots you return. Sending any of those parameters produces an `invalid_request_error`.

**Developer:** Then how should the web forms be handled?

**Support:** For work that stays inside webpages, declare the browser use tool in the same request as the computer use toolset. The two operate independently, and each has a coordinate frame of its own, so don't apply a browser position to the desktop.

**Developer:** Both seem to have a `screenshot` action. How do I know which was meant?

**Support:** Read `toolset_name` on the `tool_use` block. Desktop calls carry `"toolset_name": "computer"`, and that field is what separates shared member names such as `screenshot` or `key`.

**Developer:** We also have a ledger lookup function and want shell access.

**Support:** Both go in the same `tools` array. The bash tool, the text editor tool and your own custom tool definitions are all added alongside computer use that way.